**Troubleshooting entries in the README template**

Troubleshooting, in the README template that the plugin-dev command-development skill offers for Claude Code slash commands, covers two issues with one solution each. For a command that is not found, the advice is to ensure the plugin is installed and enabled. For a permission denial, the advice is to check file permissions and the `allowed-tools` setting, a field in the command's frontmatter.

```markdown
### Issue: Command not found

**Solution:** Ensure plugin is installed and enabled.

### Issue: Permission denied

**Solution:** Check file permissions and allowed-tools setting.
```